**`helm upgrade` showed no errors, so an unquoted all-digit text value in my self-hosted Claude Managed Agents config must have gone through intact. Do I still need quotes?**

Yes, add them. The absence of an error proves little here, because Helm might change such a value without reporting anything.

In the server's YAML settings file, quote any text that looks like a number or a boolean. An identifier made of digits is written `"0123"`, with the quotation marks, and a text value that reads like a boolean gets the same treatment. Left unquoted, the value can go wrong in two ways: the server might not start, or Helm might alter the value silently. On Kubernetes, the settings file is the chart's `server.config` value, so put the quotes there.